**Does Claude think once up front in an agent loop, or can it think again after a tool result comes back? Do I have to wire that up myself?**

With adaptive thinking on the Claude API, thinking is interleaved between tool calls, and this happens automatically. Turn the mode on in the request:

```json
{
  "thinking": {"type": "adaptive"}
}
```

Interleaved means that thinking can fall between one tool call and the next, instead of only at the start. Picture an agent that runs a test suite, gets the failures back, and then edits a file: Claude can think between those calls. Claude also decides the thinking depth for each request, with no token budget for you to set. Check that the model you use supports adaptive thinking.